**Q: How do I send a parameter that the Anthropic Python SDK doesn't define? And is it OK to fill it from whatever my users submit?**

Three request options send extra or undocumented values: `extra_query` for query parameters, `extra_body` for the body, and `extra_headers` for headers. This example uses the placeholder name `my_param`:

```python
from anthropic import Anthropic

client = Anthropic()

message = client.messages.create(
    max_tokens=1024,
    messages=[{"role": "user", "content": "Hello, Claude"}],
    model="claude-opus-5-6",
    extra_body={"my_param": True},
)
```

Passing untrusted user submissions into them is not OK. An `extra_` parameter overrides a documented parameter with the same name, so that input could replace values your code set. For security reasons, use these options only with trusted input data.